**Q: I teach 8th-grade history and I'm new to Claude for Teachers. If I ask for a differentiated lesson and forget to mention IEPs or English learners, does the top of my teacher plan say anything about learner needs?**

It does. In the social studies teacher plan template of Anthropic's `k12-lesson-differentiation` skill, the header carries a learner-needs line. When you specify needs, the line describes them. When you give none, it reads: "UDL defaults applied — sentence supports and vocabulary support across all tiers."

The rest of the header lists five fields: the standard quoted verbatim, the grade, the state, the duration in minutes, and the discipline. The discipline is one of history, civics, geography or economics, so your plan would say history.